**`auto` and the explorer: the two starting points for `ant` output**

`auto` is the default output format for `ant` commands that create or modify Claude API resources, and it prints indented JSON. List and retrieve commands start from a different default: the interactive explorer, a fold-and-search terminal view, when output goes to a terminal, and indented JSON when it is piped. `--format` overrides both defaults.

```bash
ant beta:agents retrieve --agent-id agent_01... --format json
```

That command prints indented JSON for an agent (a beta resource) even on a terminal.